**How to refresh the tracker from a registered agent's report**

These steps use the entity-compliance skill of the corporate-legal plugin (anthropics/claude-for-legal), which stores entity filing data in `compliance-tracker.yaml`.

**1. Upload the report.** Obtain a compliance report from CT Corp, National Registered Agents or a similar provider as a PDF, CSV or Excel file, then run:

```
/corporate-legal:entity-compliance --update --from-report
```

The skill directs Claude to pull four things per entity: filing type with due date, last filed date if the report has one, good standing status with its confirmation date, and the agent's flags or warnings.

**2. Confirm near-matches.** Matching is by entity name. Names that almost agree, such as two that differ only by a comma, are flagged for confirmation.

**3. Review the result lists.** Claude reports how many entities were updated and matched. Entities found in the report but not the tracker may need adding to the entity table. Tracker entities missing from the report keep their existing status.

**4. Run `/corporate-legal:entity-compliance --report` and check good standing.** That part of the report gives the last confirmed date, the count of entities with confirmed good standing out of the total, and the names of those not confirmed in the last 12 months.

**5. Follow up on agent-managed entities.** These are entities, shown by country, whose filings a local agent handles. The report advises confirming their status directly with that agent. Where no local agent is recorded, add one with `--update`.